**Q: I thought Claude's Legal plugin only sorted NDAs into colors. Can it check a full contract against our negotiating positions?**

It can. The color sorting comes from the `/triage-nda` skill, but the Legal plugin also includes `/review-contract`. That skill reviews a contract against your organization's negotiation playbook. It flags deviations from your positions, generates redlines, and provides business impact analysis. After adding the plugin, run it in any chat by typing a slash and the skill's name:

```
/review-contract
```

You can also customize the plugin so its skills follow your team's process. Read and check the result before you use or share it, since the decision stays with a lawyer.